# Troubleshooting Claude Code: `Switched to <fallback> because <model> is not available`

**Symptom.** During a Claude Code session, a message of this form appears, with real model names in place of the placeholders:

```text
Switched to <fallback> because <model> is not available
```

**Meaning.** The model you were using isn't available to your account, so Claude Code retried your request on another model.

**"I never configured a fallback."** You don't need to have done so. A fallback model chain is the list of backup models set with `--fallback-model` or the `fallbackModel` setting, but this kind of switch can happen without one. Claude Code can change models on its own when one of these providers refuses the model:

- the Anthropic API
- Amazon Bedrock
- Google Cloud's Agent Platform
- Microsoft Foundry
- Claude Platform on AWS (Claude Code v2.1.354 or later)
- Claude Models on Google Cloud (Anthropic managed) (Claude Code v2.1.354 or later)

**Fix if you want to keep working.** Run `/model` and choose a model that your account can use.

**Fix if you want an error instead of a switch.** Two changes are needed. Set this variable before you start Claude Code:

```bash
export CLAUDE_CODE_DISABLE_MODEL_ACCESS_FALLBACK=1
```

Then remove any chain you configured, which means leaving the `--fallback-model` flag off the command and deleting `fallbackModel` from your settings. With both changes made, a request for a model that your account can't use fails rather than running on a different model.